**Q: Is there a consistent way the Claude Academy course on deploying Claude Enterprise walks through each configuration choice? I'd like to know what to expect.**

Yes. In "Deploying Claude Enterprise with Confidence," every lesson that sets a configuration decision (Lessons 4 to 11) uses the same three headings, in this order:

1. **Your decision:** what you are deciding, in a sentence or two.
2. **The choices you can make:** the options, and what points you toward one over another.
3. **If you change this later:** what to consider before reversing the decision, both for you as the admin and for your members.

The third step appears for every decision. Where a change is cheap, it says so in a sentence.